**Q: I've done a few of these migrations by hand, and I'd schedule "convert the router into the main agent" as its own change before folding anything. Presumably the single-agent-loop-kit plan does the same?**

It doesn't. In the plan that Anthropic's single-agent-loop-kit produces, the router's conversion happens with the first fold, the first time a subagent is turned into a skill, tools, or both. That fold also makes the router the main agent, which means it may now answer and call tools itself. The audit step says of this conversion, "That is part of the same change." The router's inventory row already carries the verdict `main`, because it is what becomes the single loop.